**Can someone break down `ant --debug beta:agents list` word by word?**

*First week with this tool. I found that line as the example for debugging and would like to understand it before I paste it.*

It has four parts, in this order:

```bash
ant --debug beta:agents list
```

`ant` is the CLI for the Claude API. Directly after it comes `--debug`, a global flag that prints the HTTP request and response to stderr with API keys redacted. Next is the resource, `beta:agents`, whose prefix marks agents as a beta resource. Last is the action, `list`. Remove the flag and you are left with the usual `resource action` pattern, so the example is an ordinary agent listing with tracing switched on ahead of the resource name.